**Q: Our test task in a Claude Code agent team is showing "blocked." I assume I can't assign it yet and will need to unblock it by hand once the API task is done?**

Both assumptions are off. In Claude Code's experimental agent teams, a task on the shared task list can depend on other tasks, and it shows as blocked until those are completed. That status doesn't prevent assignment: you or the lead session can assign a blocked task. Self-claiming is different, since a teammate choosing its own next job takes only unassigned, unblocked tasks.

Unblocking needs nothing from you either. Claude Code manages dependencies automatically, so when a teammate completes the API task, tasks that depend on it are unblocked. A task with several dependencies stays blocked until they're all completed.